A team whose agents use a 4-series model can send and stream session events in Claude Managed Agents (beta) if the model ID is a supported one. Two of the supported IDs end in a date, `claude-haiku-4-5-20251001` and `claude-opus-4-5-20251101`. The four without a date are `claude-sonnet-4-6`, `claude-opus-4-6`, `claude-opus-4-7` and `claude-opus-4-8`. Those six form the Claude 4-series list for the session event stream.